Guessing that an hour would do, a developer at a board-game café chain made her Rust program sleep once after submitting rule summaries in bulk, then carry on. The guess has no basis: a batch in the Message Batches API can take up to 24 hours.

The Anthropic Rust SDK exposes the batch's state as `processing_status`, so the program can check it instead. It polls until the status equals `MessageBatchProcessingStatus::Ended`, pausing 60 seconds between checks and fetching a fresh copy with `retrieve` each time.

```rust
let batches = client.messages().batches();
let mut batch = batches.create(requests).await?;

while batch.processing_status != MessageBatchProcessingStatus::Ended {
    tokio::time::sleep(std::time::Duration::from_secs(60)).await;
    batch = batches.retrieve(&batch.id).await?;
}
```

`batch` is declared `mut` because each pass replaces it with the newly retrieved value. The sleep needs Tokio's `time` feature. When the loop exits, the program can read the results.